The **API settings** page in claude.ai (https://claude.ai/admin-settings/api-access) is where a Claude Enterprise organization creates an Enterprise Admin API key. After signing in, reach it through **API** under **Organization settings** and find the **Keys** section. Click **Create key**, give the key a name, select its scopes, and click **Create**. One scope adds a step: with `delete:compliance_user_data` on the key, also click **Confirm and create key**.